**Q: Our MCP server returns market data, and some of it can't be redistributed. We also want clients to show where each number came from. Are these questions the finance interest group takes on?**

Both are in scope for the Financial Services Interest Group (FSIG) of the Model Context Protocol (MCP) community. Showing where numbers came from falls under data lineage and citation: FSIG works to identify how a client can trace financial data returned through MCP back to its origin, and how it can keep citations intact when presenting that data. The redistribution question falls under data handling, where the group examines what information a client needs when a tool result includes data with usage or redistribution restrictions attached.